**Planning checklist: Claude Code marketplace policy for a fleet on several versions**

Managed settings control which plugin marketplaces (catalogs of plugins) Claude Code accepts, through the `strictKnownMarketplaces` allowlist and the `blockedMarketplaces` blocklist. Several features have a minimum client version, so compare the policy with the oldest client that reads it.

**v2.1.223 or later: owner wildcards.** `{ "source": "github", "repo": "your-org/*" }` allows all repositories of one owner. Only a whole repository name can be replaced by `*`; partial forms such as `your-org/tools-*` or `*/plugins` are ignored as invalid.

**v2.1.232 or later: key aliases.** `allowedMarketplaces` stands for `strictKnownMarketplaces`, and `additionalMarketplaces` stands for `extraKnownMarketplaces`, the key that registers a marketplace on each machine. Earlier clients ignore both aliases, so a file shared by old and new clients should stay with the canonical names. Where both spellings occur in one file, the canonical value wins.

**v2.1.232 or later: blocking cloned URLs.** A blocklist `url` entry also stops a user from adding an `https://` repository URL that Claude Code clones and doesn't fetch, for example a bare `gitlab.com` or `github.com` repository address. Adding `.git` or a ref after `#` doesn't avoid the match.

**v2.1.273 or later: marketplaces hosted on claude.ai.** Either list matches these by host, using a `hostPattern` regular expression that matches `claude.ai`:

```json
{ "source": "hostPattern", "hostPattern": "^claude\\.ai$" }
```

Placed on the allowlist, it admits the claude.ai default marketplaces and the organization's own claude.ai marketplaces. A marketplace made of one member's claude.ai uploads stays out, as does any marketplace for which claude.ai stated no scope.